# Questions from a Policy Owner About Claude Code Skills

A skill is a folder containing a `SKILL.md` file that tells Claude when and how to apply a set of instructions. These answers are for the person who owns the policy behind one.

**Does engineering have to set anything up first?**
Nothing is required. A `CLAUDE.md` file helps, since it keeps the agent's working knowledge in the repo, but skills work without it. The effort needs one policy, a named owner, and a written source of truth, which is the official text of the policy.

**Which policy should go first?**
Pick one that is enforced inconsistently today. Typical candidates are a brand rule, an API design convention, or a security standard.

**Do I write the skill myself?**
An engineer writes it from your source of truth, using Claude to help.

**What is my role afterward?**
Whenever the policy changes, the skill is changed to match and you sign off on the change. You review skill changes like code. Session traces log skill invocations.

**How do we measure success?**
Track two numbers. The leading indicator is the time from your approval of a policy change to the merge of the updated skill, read from the PR on the skill folder. The lagging indicator is the count of PR review findings that cite your policy, which should fall toward zero.

**What if the findings stay high?**
There are two explanations: the skill isn't triggering, or its text has drifted away from the official policy.